A veterinary clinic network has Claude read appointment slots from an in-house scheduling server. The on-call engineer keeps no reminder for certificate dates, assuming that everything renews in the background.

That assumption fails for one piece of the clinic's Claude Enterprise MCP tunnel: its certificate authority (CA), which signs the proxy's server certificate. The tunnel stack doesn't renew the CA, and once the CA expires, requests through the tunnel fail. Someone has to move the running tunnel to a new CA.

The reminder date depends on how the tunnel was deployed. In general, the replacement has to be finished before the CA's expiry date. A team that supplied its own CA and its key has an earlier deadline: the replacement must be finished more than 90 days before expiry. If a leaked credential prompted the work, the engineer first checks whether the case calls for a leak response.